**Two build fixes for C++ projects using the Zoom Meeting SDK for Windows**

Reordering `#include` lines and filling in unimplemented virtual methods solve two different compile failures, according to the Zoom plugin's zoom-meeting-sdk-windows skill. A corrected include order clears errors that mention `uint32_t` or `AudioType`. Implementing every virtual method of an SDK interface clears the abstract class error. The skill points to its Build Errors guide for the first problem and its Interface Methods guide for the second.